C#'s `AnthropicBedrockApiTokenCredentials` and Go's `aws.Config` play the same part in the Anthropic SDKs: each bundles a bearer token, an alternative to AWS credentials, with a region for Claude on Amazon Bedrock's `bedrock-runtime` endpoint. The C# object goes to the `AnthropicBedrockClient` constructor. The Go struct goes through `bedrock.WithConfig` into `anthropic.NewClient`.

```csharp
var client = new AnthropicBedrockClient(
    new AnthropicBedrockApiTokenCredentials
    {
        BearerToken = "your-bearer-token",
        Region = "us-west-2",
    }
);
```

```go
cfg := aws.Config{
	Region:                  "us-west-2",
	BearerAuthTokenProvider: bedrock.NewStaticBearerTokenProvider("your-bearer-token"),
}
client := anthropic.NewClient(bedrock.WithConfig(cfg))
```